**A config value that stops matching after a move to Amazon Bedrock**

A real-estate listing writer was prototyped on the Claude API with the model name `claude-sonnet-5`. The company now deploys through Amazon Bedrock, and the developer wonders whether the copied string is still right.

It isn't. Claude Sonnet 5 has its own model ID, the string that selects the model, on each of the two Bedrock offerings:

| Platform | Model ID |
| :-- | :-- |
| Amazon Bedrock | `anthropic.claude-sonnet-5` |
| Amazon Bedrock (bedrock-runtime) | `global.anthropic.claude-sonnet-5` |

Everywhere else the plain `claude-sonnet-5` applies: the Claude API, Microsoft Foundry, Claude Platform on AWS, and Claude Models on Google Cloud, whether Google managed or Anthropic managed. Claude Platform on AWS is easy to confuse with Bedrock, but it takes the unprefixed ID. The developer checks which Bedrock offering the team uses and sets the matching prefixed value.